# Decision guide: tunnel, self-hosted sandbox, or both

Claude Managed Agents (beta) offers two features that both involve your own infrastructure. A **self-hosted sandbox** determines where the agent's code runs: a worker process that you operate executes the tool calls. An **MCP tunnel** determines how Anthropic reaches MCP servers in your network. Adopting one doesn't require the other, so match the need to the setup.

| Need | Setup |
|---|---|
| The agent must query an inventory database behind your firewall, and its code may run anywhere | Anthropic's cloud sandboxes plus a tunnel to the private MCP server in front of the database |
| Code must run on your build machines, and the tools come from a public MCP server | Self-hosted sandbox, no tunnel |
| Execution and tool access should both stay inside your boundary | Self-hosted sandbox plus a tunnel |
| Code runs on your machines, the MCP server is private, and you don't want a tunnel | Self-hosted sandbox, with the MCP server wrapped as custom tools that your worker serves |

The first row surprises people most. A private server, whether it fronts a database or an internal API, is no reason by itself to run a worker, because a cloud-sandbox session can reach it through a tunnel.

The last row depends on having a worker, since the worker is what serves the wrapped tools.

With a self-hosted sandbox, tool inputs and outputs still flow to Anthropic's side so the model can decide its next step. After choosing, send a trial task and follow the agent's work in real time on the session event stream, which also covers sessions on self-hosted environments.